Fatima builds an assistant for a property management company and has packages of guidance for leases, maintenance and move-out inspections. She fears that making all of them available to Claude means spending tokens on every page and script, even when a tenant asks about only one topic.

Claude skills handle this with progressive disclosure, which means loading content in three stages to optimize token usage. In the first stage, only metadata is present: each skill's name (up to 64 characters) and description (up to 1024 characters), which are always visible. In the second stage, a skill's instructions load when that skill is relevant. In the third, its resources, meaning scripts and files, load as needed during execution. For a lease question, the inspection skill contributes just its name and description. Fatima can therefore build each topic as its own skill, with a description that says what it does.